The owner of a small stamping plant is wary of letting an assistant near purchasing. Her worry is simple: she might come in one morning to find that a supplier was emailed, or a job handed out, without anyone on her staff choosing to do it.

The `supplier-quote-request` skill in the Claude for Manufacturing plugin divides the work so that this is ruled out. Claude is told to draft, track, compute and recommend. The buyer sends every email and makes the call. In the skill's words, it "never sends, never awards, and never closes on a quiet supplier", meaning that a supplier's silence does not end that supplier's part in the event.

Its compatibility note repeats the rule: "Nothing goes to a supplier, and nothing is awarded or ordered, except by the buyer."